Aisha's room-booking widget lets people pick morning, afternoon, or evening from a dropdown. Inside Claude, the open list gets cut off at the edge of the card, and testers on phones struggle to tap the right entry.

The widget is an MCP App, an interactive interface displayed within a Claude conversation. MCP Apps should prefer controls with visible options over menus and dropdowns. Menus conflict with the host container and are harder to use on mobile. Dropdowns, context menus, and popover panels can be clipped by container boundaries or create z-index conflicts with the host UI, which matches the symptom Aisha sees.

The recommended replacements are segmented buttons, toggle chips, and inline tabs. Aisha can turn the three time slots into a segmented button, show room features as toggle chips, and use inline tabs to switch between floors, so that every option is on screen without opening anything.